Between two client calls, a solo immigration attorney has only a few minutes and wants to start looking at skills that other lawyers have shared. The quick setup of the cold-start interview in the `legal-builder-hub` plugin, from the anthropics/claude-for-legal repository, fits that gap. The interview's preamble puts it at about 2 minutes.

In that time the setup collects two things from him: his role and his practice area or areas. The rest is filled with working defaults for the registry watchlist, the update cadence and the allowlist, which is the file that gates installs and which starts out permissive by default. He launches it with:

```
/legal-builder-hub:cold-start-interview
```

and picks quick when asked. The preamble notes that he can upgrade any time by running the command with `--full`.